**Questions from Kubernetes operators about secrets in self-hosted Claude Managed Agents**

*Our own worker has the server API key in an environment variable. Is that a problem?*
Yes, agents can read it there. Take it out of the worker before anything else. After that, replace the server API key and your environment keys.

*Where does the new server API key go?*
With clients and your own workers stopped and no session running, set `CMA_SERVER__API_KEY` in the `cma-server-keys` Secret. Deployments whose objects have the earlier names use `cma-onprem-server`. Leave the rest of the Secret untouched, because your encryption key is stored in it.

*How is the server restarted?*
Save the logs, scale the server's Deployment down to zero, and scale it up again only after its pods are gone. Hand the key to your clients, then start the clients and your workers.

*Argo CD manages our deployment. Does that affect the steps?*
Turn its automated sync off first, and do the same for any similar tool. Otherwise it can undo your edits and restart things you stopped. Sync can come back on once everything runs again and the configuration that the tool deploys from matches what you deployed.

*Our workers use the `srt` sandboxing script. What do we do?*
Code in the sandbox could read the environment key. Redo the setup of the script and its policy using the documentation in the new release's archive, and replace the environment key afterward.

*Can we replace egress gateway credentials in the same session?*
Only if every egress gateway is already upgraded. The affected ones are `environment_variable` credentials with `%25` in the value or `%2` at its end, which sandbox code could read. Waiting keeps the replacements from being exposed too.